Group A, Group B and Group C are the names that tiers carry on student documents made by `k12-lesson-differentiation`, a skill in Anthropic's k12-teacher-skills repository. Group A is the below tier, Group B the at tier and Group C the above tier. The document's `title` carries the group letter per the subject template, while the `eyebrow` has no level wording and stays as:

`"[Grade] [Subject] · [standard_code]"`

The association between letters and levels is carried by the teacher plan's tier labels, such as "Below (Group A)".